A setting for `/math-proof:siege`, a skill in Claude Code's math-proof plugin, is a token of the form NAME=value at the start of the invoking message. NAME is a word of two or more capital letters and underscores, and value is a whole number. DIR, the run directory, is the exception: its value is a path, quoted if it contains spaces. Settings are placed before the problem:

```
/math-proof:siege MAX_ROUNDS=8 WAVE_DEEP=6 <problem statement>
```